A crossword publisher put a small logging proxy between its clue-drafting agents and the Claude API. Familiar models run fine, yet an agent that names a newly released model can't be saved.

The publisher's self-hosted Claude Managed Agents server uses the default `anthropic` provider, with the proxy's address in `ANTHROPIC_BASE_URL`. Under `anthropic`, the server discovers a model newer than its release by reading the provider's model list. A gateway named in `ANTHROPIC_BASE_URL` might not serve that list, and when the server hasn't found the model, saving the agent fails with `model is not supported`.

Adding a model entry to the server's settings lets the server use the model without the list, so the proxy can stay as it is. The entry should set `effort_default`; otherwise the model can inherit an earlier model's default effort level. The developer then restarts the servers.